**`rubric.md` Part 3: calibrating the screen alone**

`rubric.md` Part 3 in binder-gauntlet, a skill in the anthropics/life-sciences repository, is tied to a second use of the PD-L1 sample besides a full first run of the guide: calibrating the screen on its own. In this mode the user sends the reference panel of control sequences through their screen and runs nothing else. The sample README puts the cost at about one GPU-hour.